An earlier directory stops serving its files once a self-hosted Claude Managed Agents server changes to another Files API file store. Files saved in that directory return a `500` error, and the error lasts until the server is changed back to it. A directory is a file store option for servers on one host, and the Files API is in preview on self-hosted servers.